**Q: Once the marketing plugin finishes a competitive brief, does it suggest anything to do next?**

Yes. Anthropic's competitive-brief skill has Claude follow the brief with the question "Would you like me to:" and four offers:

- "Create a battlecard for your sales team based on this analysis?"
- "Draft messaging that exploits the positioning gaps identified?"
- "Dive deeper into any specific competitor?"
- "Set up a competitive monitoring plan?"

The battlecard in the first offer is what the skill defines as a one-page competitor reference for sales and marketing teams. These four items are posed as questions after the brief, so the user chooses whether to pursue any of them.